**Q: We're a small company with no machine learning team. Is fine-tuning Claude 3 Haiku out of our reach?**

Anthropic says it is not. Its July 10, 2024 announcement described the fine-tuning API for Claude 3 Haiku in Amazon Bedrock as easy to use. It stated that companies of all sizes can work with it without extensive in-house AI expertise or resources, and that anyone can fine-tune models with no deep technical expertise required. You would still need to supply the training data, a set of high-quality prompt-completion pairs showing the ideal outputs you want from Claude for your task.